Sessions that break silently when a web app runs inside the Zoom client can be a sign of wrong cookie settings. The embedded browser that hosts Zoom Apps has a specific requirement, listed under "Cookie Settings Matter" in the `zoom-apps-sdk` skill of the Zoom plugin for Claude. Cookies have to carry two attributes together, `SameSite=None` and `Secure=true`.